**"Parallel tool use is automatic, right?"**

*A developer who assumed so writes:* Claude returns three tool calls in one response, so I figured they already run in parallel.

*Correction:* Parallel tool use on the Claude API means only that the model asks for several independent tools in one response. Running them is your application's job, and a `for` loop runs them one at a time. In Python, with your own async `run_tool` function:

```python
results = await asyncio.gather(*(run_tool(call) for call in calls))
```

Also confirm that nothing in your code disables parallel calls, and return all the results in one user message, before any text. Tools with side effects or ordering requirements, such as creating a record and then updating it, may need to stay sequential.